"Model IDs and versioning" is a Claude Platform reference page found at https://platform.claude.com/docs/en/about-claude/models/model-ids-and-versions. It explains how three things work: model IDs, aliases, and pinned snapshots. A model ID is the string that identifies a model on a given platform, such as `claude-opus-5` for Claude Opus 5 on the Claude API or `anthropic.claude-opus-5` for the same model on Amazon Bedrock.